**How Claude Code assigns server-managed settings by group**

An organization on a Claude Enterprise plan can configure Claude Code for its members through server-managed settings. Previously this meant one organization-wide configuration that applied to everyone. Group-based settings change that arrangement: Owners on Enterprise plans can now give each group of members its own Claude Code server-managed settings.

The groups have two possible origins. They can come from the organization's identity provider through SCIM, or they can be created in the admin console.

A member may belong to more than one group, so a rule is needed to decide which configuration applies. The rule is a ranking. The organization puts its groups in order, and each member gets the configuration of the highest-ranked group they belong to. That configuration applies whole. Configurations don't merge, which means a member of two groups does not receive some settings from one group and some from the other. The lower-ranked group's configuration plays no part for that member.

Members who belong to no group are handled by a separate configuration called Everyone else. When the organization has set an Everyone else configuration, ungrouped members get it. When it has not, those members get no server-managed settings at all.

Under group-based settings, a member therefore ends up in one of three situations: they have the full configuration of their highest-ranked group, they have the Everyone else configuration, or they have no server-managed settings.